**Giving a Docker Desktop build more memory for the Claude Code install**

Build containers in Docker Desktop draw on the memory allocated to the Docker Desktop virtual machine, and they share it. Giving that virtual machine more memory is therefore one remedy for a build that hangs while installing Claude Code. The control for it is the memory limit under **Settings > Resources** in Docker Desktop, and the build needs to be run again once the limit is higher.